**Testing cap rules for Linked billing apps**

The testing cap rules govern a customer's monthly spend cap while a Linked billing app (Claude Platform OAuth, beta) is in testing, in review, or not approved. The approval page requires a cap of $50 USD or less, and its amount field starts at $50 USD. **Continue without a limit** isn't offered. In the Claude Console the cap can't be removed, and $50 USD is the largest cap that a customer can set.